**BM25 tool search in the Claude API**

BM25 is one of two variants of the tool search tool, which lets Claude find tool definitions on demand. It is declared with the type `tool_search_tool_bm25_20251119`:

```json
{"type": "tool_search_tool_bm25_20251119", "name": "tool_search_tool_bm25"}
```

Given this entry, Claude 4.5 and later models describe the tool they need in a natural language query, where the other variant would have them construct a regex pattern. Each BM25 query has a maximum length of 500 characters.